**Research Desk workshop prerequisites**

The Research Desk workshop in Anthropic's anthropics/cwc-workshops repository has three requirements. It needs an Anthropic API key with Managed Agents access, created in the Claude Console under Settings → API keys. It needs Node.js 22+, which can be checked as shown below. It also needs an email address for the SEC, since EDGAR requires a contact identity on automated requests; any real address works.

```bash
node --version
```